Some tool connections work under the HIPAA configuration with no Owner action at all and yet fall outside the Business Associate Agreement (BAA). In Claude Enterprise organizations, an MCP server that a member sets up on their own computer, known as a local MCP server, is one such case for Claude Code and Cowork sessions. An organization can disable these servers through managed settings or the Claude Desktop policy. Where they stay on, Owners should tell members that protected health information (PHI) does not belong in them.